**From a rejected write or a new memory version back to its setting**

Two Claude Managed Agents sessions each try to save a note into a mounted memory store (beta). In the first, the filesystem refuses the write. In the second, the write succeeds and leaves a memory version, an immutable record of the change, credited to that session. The first store was attached as `read_only`. The second was attached as `read_write`, which also applies when nothing is specified. Both values belong to the `access` field (`Access` in C# and Go) of the `memory_store` resource.